A corporate development manager at a veterinary services group, just acquired by a private equity fund, assumes that scouting smaller companies to buy can wait until the second year. The value-creation-plan skill in Anthropic's anthropics/financial-services repository, part of the private-equity plugin, advises otherwise. One of its notes reads: "Add-on M&A is often the largest value creation lever — start the pipeline on Day 1". Add-on M&A means bolt-on acquisitions that add revenue and capabilities, and the pipeline is the set of prospective targets. The skill says "often", so the claim is not made for every deal, but the size of the lever is its reason for starting immediately. Add-ons appear elsewhere in the skill too: as a revenue growth lever, under platform building, and as their own row in the bridge from current to target EBITDA.